The details of an organization invite in the Claude API are spread over named fields, as the example response shows. The address is in `email`, the role in `role` and the state in `status`. Three timestamps appear: `invited_at`, `expires_at` and `accepted_at`. The creator is in `created_by`, with `type` `"user_actor"` plus a `user_id`. The remaining fields are the array `rbac_group_ids`, an `id` such as `invite_015gWxCN9Hfg2QhZwTK7Mdeu`, and `type` set to `"invite"`. Such objects fill the `data` array returned by `GET /v1/organizations/invites` (List Invites).